**The `Participant` interface**

`Participant` is the Level 3 object in the hierarchy of the Zoom Video SDK for Web, the deepest level in the Zoom plugin's "Singleton Hierarchy: Navigation Guide". The guide shows eight fields: a numeric `userId`, a string `displayName`, five booleans and `audio`. Unlike `muted`, the `audio` field is not a boolean; it holds an empty string, `'computer'` or `'phone'`.

```
userId         → number
displayName    → string
bVideoOn       → boolean
muted          → boolean
audio          → '' | 'computer' | 'phone'
sharerOn       → boolean
bShareAudioOn  → boolean
isHost         → boolean
```